**Decision guide: does a task fall within Azure Cosmos DB Assistant's stated scope?**

The Claude plugin marketplace on claude.com lists a plugin called Azure Cosmos DB Assistant. Two questions show whether a piece of work matches what its listing says that it handles.

**First, which database is involved?** The listing presents the plugin as an expert assistant for Azure Cosmos DB. A task on that database passes the first test. A task on a different database lies outside the description, which names no other product.

**Second, what kind of help is needed?** The listing claims four areas, and a task can be sorted against them:

- A developer who is working out how to organize the data for a new application has a data modeling question.
- Someone who wants a particular query to run more efficiently is asking about query optimization.
- A team that is adjusting its database to perform better is doing performance tuning.
- An engineer who wants to know the recommended way to do something is looking for best practices.

When the work concerns Azure Cosmos DB and fits one of these four headings, it matches the advertised scope of Azure Cosmos DB Assistant. The plugin's marketplace page, https://claude.com/marketplace/plugins/azure-cosmos-db-assistant, carries this description and showed 1,644 installs when it was recorded.